Anthropic's Enterprise AI Transformation Guide addresses how to staff an AI pilot once an organization has aligned on the project. It advises structuring pilot teams with clear roles and dedicated time commitments. The approach it warns against is treating AI as an additional responsibility for resources that are already stretched.